Labels in the leftmost column, historical years ahead of projection years, a visible border between the two groups of periods, and the same column order on every tab: these are the points Claude looks for when it reads the columns of a template linking the Income Statement, Balance Sheet and Cash Flow Statement. The review happens before any data is entered, as part of learning the existing layout. Anthropic sets out the checklist in the 3-statement-model skill of its anthropics/financial-services GitHub repository.